**Why penalizing honesty about AI backfires**

Responsible use of AI cannot be had without honesty about that use, so a workplace that punishes candor ends up without responsibility as well. For this reason, an organization writing rules about tools such as Claude should steer away from framing AI use as suspect in itself. Avoiding such policies is one of the practical steps toward a culture in which people write AI diligence statements, the disclosures that describe AI's role in a deliverable and affirm who is accountable for it.